A real-estate listing writer saves whatever text streamed onto the screen, and occasionally a saved description stops mid-sentence.

The streamed text in Claude Managed Agents (beta) comes from event deltas, which are best effort. Under load the server might shed deltas, leaving only a prefix of the text. The buffered `agent.message` still arrives complete and is the record, so the app should save that.

In the Python SDK, with in-progress snapshots held in a `previews` dictionary keyed by event ID, one call replaces the preview and closes it:

```python
for event in stream:
    match event.type:
        case "agent.message":
            preview = accumulate_managed_agents_event(
                previews.pop(event.id, None), event
            )
            text = "".join(block.text for block in preview.content)
```

`previews.pop(event.id, None)` removes the entry, or yields `None` if no preview existed. The lookup works because the buffered message's `id` equals the ID that `event_start` announced.